**Why does my Managed Agents agent get an error when it fetches one URL, while its searches succeed but never show certain sites? Networking is `limited`.**

Both symptoms come from `allowed_hosts`. In Claude Managed Agents (beta), the `web_search` and `web_fetch` tools run on Anthropic's servers rather than in the sandbox, yet a cloud environment with `limited` networking applies its `allowed_hosts` list to them as well. The two tools react differently to a host that the list does not match. `web_fetch` returns an error result to the agent for such a URL, whereas `web_search` omits results from that host. Adding the host to `allowed_hosts` lifts the block for both tools, with a side effect to weigh first: a host that you add for these tools is also open to the sandbox.